A contracts manager wants to send a vendor a letter demanding payment. She is not an attorney and wonders whether her tool will check with her first.

The litigation-legal plugin's `cold-start-interview` skill (GitHub repository anthropics/claude-for-legal) has Claude tell non-lawyer users that it will pause before steps with legal consequences: sending a demand, responding to a subpoena, issuing or releasing a legal hold, filing a brief, submitting a privilege log, designating documents in discovery, closing a matter, or accepting a settlement. It will ask whether she has reviewed the step with an attorney and put together a short brief so that conversation is fast. The skill says this "isn't a disclaimer." It reflects the difference between what the plugin is good at (research, organization, structure) and licensed legal judgment about a specific situation, which a tool can't give.